Not every record in Zoom's sample CRM app came from a live API call. On some screens, demo records were hardcoded and sat next to data requested through live calls. The Zoom plugin for Claude reported this when its phone skill reviewed the CRM-Sample repository at https://github.com/zoom/CRM-Sample, and the observation is written in the reference file `crm-sample-validation.md`.